Sign-in to Claude Desktop on 3P fails for a hospitality group's pilot users, and the identity team reports that their provider refuses `offline_access` for this client. The deployment reaches Vertex AI through Workforce Identity, configured in the `inferenceVertexWorkforceOidc` object (since version 1.10628.0) that describes the company's OpenID Connect provider.

That scope is requested by default. The object's `scopes` attribute is a space-separated string that defaults to `openid profile email offline_access`. For a provider that rejects `offline_access` on this client, the administrator turns on the boolean `omitOfflineAccess`:

```json
{
  "inferenceVertexWorkforceOidc": {
    "clientId": "<client ID>",
    "issuer": "https://idp.example.com",
    "omitOfflineAccess": true
  }
}
```

The cost is that users sign in again each time the token expires, so the option should stay off unless the provider rejects the scope.